**How do I pair streamed search results with the search that produced them?**

*Terse version: Claude API, tool search, SSE. What's the join key?*

Match on the `srvtoolu_...` ID. Results don't extend the `server_tool_use` block that started the search. They arrive in a new content block of type `tool_search_tool_result`, delivered in that block's `content_block_start` event, and its `tool_use_id` equals the search call's `id`:

```sse
event: content_block_start
data: {"type": "content_block_start", "index": 2, "content_block": {"type": "tool_search_tool_result", "tool_use_id": "srvtoolu_xyz789", "content": {"type": "tool_search_tool_search_result", "tool_references": [{"type": "tool_reference", "tool_name": "get_weather"}]}}}
```

Inside, `content` is a `tool_search_tool_search_result`. Its `tool_references` array lists `tool_reference` entries, each naming a discovered tool in `tool_name`. Claude then continues with those tools. Don't send a `tool_result` for the `srvtoolu_...` ID on the next request, because the API rejects it.